Rosa is a technical writer who uses Claude Code inside VS Code. Each request fills the chat with file reads and commands, and she scrolls past them all to find the answer.

Focus view in the Claude Code VS Code extension fits her need. Added in Claude Code 2.1.221 (August 4, 2026), it hides tool activity behind an expandable summary for each turn. A live indicator shows the running tool, so Rosa can still tell that work is under way, and she can expand a turn's summary whenever she wants the detail.

Focus view is a toggle in the chat menu. Rosa can also switch it with the shortcut `Ctrl+Alt+F` or with the command named "Claude Code: Toggle Focus view".